Saving the average employee time on common tasks is one way to count AI's payoff in knowledge work. Another, possibly more impactful, is finding specific workflows whose automation makes a department or domain significantly more efficient to run. These were the two lenses DoorDash was using when Andy Fang, its co-founder and CTO, spoke with Boris Cherny for Office Hours, and he cautioned that DoorDash was still early and exploring in this area.